Irina Bangura's report of who signed off on higher spending caps crashes on an old entry where the approver has no name or email. In the Claude API, the `resolved_by` field of a spend limit increase request names who approved or denied it, and her report has to handle more than one shape. The actor is either a user within the organization or a scoped Admin API key acting on the organization's behalf, and the field itself can be null.

For a user, `name` and `email_address` are null when the underlying account is unavailable or has been deleted. The `deleted` flag is true only for deleted accounts, so null names with `deleted` false point to an unavailable account.